**Chat and Cowork unified** is the setting an admin turns on as the first standard step toward Claude Science (beta) in Claude. It's in **Organization settings > Capabilities**, and **Cloud code execution and file creation** should be on first. Enabling it gives it to everyone with a User, Admin, or Owner role, even people who don't use Claude Science; if custom roles are listed, uncheck any that shouldn't get it. To leave members out on Enterprise, first give them a custom role with the features they need, set their role to **Custom**, and confirm none of their custom roles includes it.